**Q: Writing a little helper that builds Claude batch entries for PDFs. How many keys does each dict need, and what nests where?**

Two keys sit at the top level of every entry in the Message Batches `requests` list. `custom_id` is a label that you choose, such as "my-second-request". `params` holds the request itself: `model`, `max_tokens` and `messages` all nest beneath it rather than alongside `custom_id`.

A Python helper that follows that shape, taking a base64-encoded PDF string:

```python
def make_entry(custom_id, pdf_data, prompt):
    return {
        "custom_id": custom_id,
        "params": {
            "model": "claude-opus-5-6",
            "max_tokens": 1024,
            "messages": [
                {
                    "role": "user",
                    "content": [
                        {
                            "type": "document",
                            "source": {
                                "type": "base64",
                                "media_type": "application/pdf",
                                "data": pdf_data,
                            },
                        },
                        {"type": "text", "text": prompt},
                    ],
                }
            ],
        },
    }
```

Collect the returned dictionaries in a list and pass it as `requests` to `client.messages.batches.create`.